**Claude Tag's identity in channels**

In channels, Claude Tag acts as itself, and each action it takes that way carries the service-account identity, meaning Claude's own account. There is one exception: a task that uses a member's personal connectors. Those connectors run with that member's permissions, and what they do is recorded under that member's name instead of under Claude's identity.